**Identifying a spawnable agent by ID and version**

Two values describe each agent that a coordinator on Amazon Bedrock may spawn as a session thread: a string `id` and a numeric `version`. Neither sits directly on the list entry. Both are read-only fields wrapped in an `agent` object, which every entry of `multiagent.coordinator.agents` contains. This shape comes from the `anthropic_beta_bedrock_agent` data source for Managed Agents in the Anthropic Terraform provider, currently in public beta.

```
multiagent.coordinator.agents
  agent
    id       (String)
    version  (Number)
```